The brewery's batch-tracking tools already sit behind an MCP server, yet the Java chat assistant for the cellar staff redefines each of them by hand and relays every call itself. The developer wants Claude pointed at the server instead.

The MCP connector on Claude Platform connects Claude to such a server. It is a beta feature in the Anthropic Java SDK, so the request is built with the `MessageCreateParams` from `com.anthropic.models.beta.messages` and sent through `client.beta().messages()`.

Setup takes two builder calls on that request. `.addMcpServer(...)` declares the server, and `.addTool(...)` adds a `BetaMcpToolset` whose `mcpServerName(...)` names that server.

```java
.addMcpServer(...)
.addTool(BetaMcpToolset.builder().mcpServerName(...).build())
```

The first set of dots stands for the brewery's server details and the second for the server's name. The developer writes both lines, since the connector uses the server entry and the toolset together.